**Grepped my whole mod for the reason in `settings.read: refused to the engine`. No hits. Now what?**

Turn your attention to the other Claude Code mods in the session. That debug log line means Claude Code's request for settings was refused and every `settings.read` hook's value was discarded. Since the reason in the parentheses isn't in your code, turn off your other mods one at a time and check a fresh debug log for `refused to the engine` after each one. The mod you turned off just before the line disappears is the one that refused.

One exception applies: if you're in an organization that deployed one of those mods, ask your administrator to turn it off.